**Governance in a Claude Enterprise deployment**

A Claude Enterprise deployment involves five decisions, and Governance is the third. By this point the organization has settled what Claude can reach. Governance deals with the customizations that change how Claude works, and it asks one question at several layers: how much of what one member sets up can reach other members? Three types of customization fall under it.

*Skills and plugins.* A skill is a folder that holds instructions, scripts and resources, and Claude loads it when a task calls for it. Its practical effect is to package a workflow so that Claude carries it out the same way every time. Because the team's conventions live in the skill, nobody has to explain them again in each conversation. A plugin is a bundle of skills and other components that installs together.

*Projects.* A project is a workspace with its own context and files, and these persist for everyone who works in it. The projects sharing setting determines whether a project built by one member can be shared with others in the organization, and how widely.

*Organization instructions.* These are a block of guidance included in members' conversations with Claude, on the surfaces that support them. They act as the organization's always-on context. Standing facts belong here, such as who the organization is and how it is structured. Standing instructions belong here too, such as the tone for customer-facing writing or a rule that Claude cites the source document whenever it quotes internal material.

A skill and organization instructions differ in when they apply. Claude loads the skill only when the task calls for it, whereas organization instructions are always on wherever they are supported.